**`desktopSessionCleanupPeriodDays`**

`desktopSessionCleanupPeriodDays` is a Claude Code setting that puts an age limit on transcripts coming from the Code tab in Claude Desktop. A transcript is the stored record of a session's conversation. The setting goes in user settings or in managed settings. It is separate from `cleanupPeriodDays`, the `settings.json` option that changes Claude Code's 30-day transcript retention.